**The event stream that closes one minute after expiry**

One minute past token expiry is the cutoff for one kind of event stream on a self-hosted Claude Managed Agents server. If you're working out which streams may still be open after a sandbox compromise, sort them by the credential behind them. Those started with a leaked key or a worker token can last until a server restart. The kind with the one-minute cutoff is a stream opened by a single sign-on token.